Jakob Emmerling's Code with Claude session, "What legal agents inherit from coding agents: lessons from Legora," covered how Legora rebuilt parts of its legal-AI agent. The session description names three areas that were rebuilt around coding-agent principles: document editing, linting, and bulk review. Emmerling, a Staff Software Engineer at Legora, spoke about that work, and the session also showed the agent live.